Over a semester, a university library's reference chat has grown slower to begin answering. Several things changed in that period: the instructions sent to Claude became more elaborate, the team switched models, and the campus network was reconfigured. The developer needs a list of suspects.

The symptom is a higher time to first token (TTFT), the time between a model receiving a prompt and generating the first token, or smallest unit, of its output. A lower TTFT means the model can start its response faster, giving a more seamless and engaging user experience.

Four factors can influence TTFT: the complexity of the prompt, network conditions, hardware capabilities, and model size. The library's changes may touch three of them. The developer measures TTFT with the older, simpler prompt, then from another network, then with the previous model, altering one factor at a time.